**Q: Budgeting question before we adopt customer-managed keys for Claude. We run on Google Cloud. Can the key live there, and might it add a line to our cloud bill?**

Google Cloud KMS is one of three supported homes for the key in Anthropic's customer-managed encryption keys (CMEK) feature. The other two are AWS KMS and Azure Key Vault. In each case the key lives in that provider's key management service, in your cloud rather than at Anthropic.

As for the bill, your cloud provider might charge for the key, so check that provider's pricing when you plan the budget. The same caveat holds whichever of the three you choose.